While forecasting costs for a podcast show-prep tool, a developer stalls on one question. Her lead agent runs on `claude-opus-5-6` and delegates guest research to a helper on `claude-haiku-5-5`. She fears the helper inherits the lead's prompt and gets charged at the lead's price. In Claude Managed Agents (beta), that does not happen. An entry in the roster, the `predefined_agents` list inside the coordinator's `multiagent` block, merely points to another agent, as `worker.id` does in this Python SDK fragment:

```python
"subagents": {"type": "enabled", "predefined_agents": [worker.id, {"type": "self"}],
              "inline_agents": {"type": "disabled"}}
```

The worker runs with the `model`, `system` and `tools` from its own configuration, and its tokens are billed at the rates of its own model. Her forecast should price the helper's reading at Claude Haiku 5.5 rates and the lead's own tokens at the `claude-opus-5-6` rates.